# Decision guide: when and how to run privacy-legal's cold-start interview

The cold-start-interview skill in the privacy-legal plugin (Anthropic's anthropics/claude-for-legal repository) builds the plugin's practice profile, a CLAUDE.md file at `~/.claude/plugins/config/claude-for-legal/privacy-legal/CLAUDE.md`.

**Is this the right skill?** It is meant for the first run, for a CLAUDE.md that is missing or still holds placeholders, for requests like "set up the privacy plugin", "onboard me" or "configure privacy", and for re-running the interview or re-checking integrations.

**Which form of the command?**

- Plain setup uses `/privacy-legal:cold-start-interview`.
- Adding `--redo` runs the interview again.
- Adding `--check-integrations` re-probes integrations only. Choose it after connecting or disconnecting an MCP (Model Context Protocol) connector, when the plugin should notice the change without a full setup. It re-checks document storage, Slack and scheduled-tasks, updates `## Available integrations` in the profile, and does not re-interview.

**What will happen, given the state of the profile?**

| State of the config CLAUDE.md | What the skill tells Claude to do |
|---|---|
| The file does not exist | Start the interview |
| It contains `<!-- SETUP PAUSED AT: -->` | Greet the user and offer to resume from that section |
| It has `[PLACEHOLDER]` markers but no pause comment | Offer to start fresh or resume where the placeholders begin |
| It is populated, with neither placeholders nor a pause comment | Treat it as configured and skip unless `--redo` is given |

A populated profile without `--redo` also requires confirmation before it is overwritten.

**Is there a profile in the old location?** When a populated CLAUDE.md with no `[PLACEHOLDER]` markers sits at `~/.claude/plugins/cache/claude-for-legal/privacy-legal/*/CLAUDE.md` and none exists at the config path, Claude copies it across and shows the user what was migrated.